A debate coach wants briefs delivered as JSON, with arguments for and against a motion and a footnote behind every claim. The developer switches on both schema-shaped replies and Claude's citations in one request, and gets a 400.

Citations and structured outputs are incompatible on the Claude API, so a request that combines them returns a 400 error. A single request can use a JSON schema in `output_config.format` or citations, but not both.

Web search is a separate matter. On Claude Opus 5.6 and Claude Sonnet 5.6 it works together with structured outputs, so Claude can look up material for the brief, but the JSON carries no citations. The developer keeps the schema, drops citations and calls `messages.create()`, because the Python and TypeScript `messages.parse()` reads the first `text` block while the JSON is read from the last.